Employees of a translation bureau each receive a monthly note showing how much they used Claude and what it cost. The job behind it pulls the per-user usage report and the per-user cost report from the Claude Enterprise Analytics API, then matches rows to the staff directory by email. After the job's `anthropic-version` header changed to `2026-10-21`, no row matched anyone.

In API version `2026-10-21`, both per-user reports dropped `actor.email`. The field to use instead is `actor.email_address`. In the bureau's JavaScript, where `row` is one parsed report entry:

```javascript
const email = row.actor.email_address; // previously row.actor.email
```

The change touched the usage report and the cost report alike, so the developer updates the matching code for each of them. Fixing only one would leave half of every monthly note empty.